Edit the script, regenerate the whole report, open a browser, click into a conversation: a developer on a public library's catalog assistant has repeated that loop five times. All he wants to know is whether his eval runner now saves its conversations in the right format.

The claude-api skill's eval report tooling has a shorter path. Passing `--check` to the full builder, `build-report.mjs`, runs the trace lint, a format check on the saved traces, without rendering the report.

```bash
R="<base directory>/shared/evals/report"
node "$R/build-report.mjs" .claude/hillclimb/<flow>/ --check
```

The base directory is the "Base directory for this skill" shown when the skill loads. The flag is useful when the Transcripts tab has shown one giant blob, missing turns or raw tool-call JSON, all signs of a faulty trace writer. After the fix, he runs the builder without `--check` to rebuild `report.html`.